`event_start` and `event_delta` are event types on Claude Managed Agents session event streams, added June 30, 2026. They previewed an agent message's text as it was generated, ahead of the complete `agent.message` event. The feature, called event deltas, was opt-in: a client added the `event_deltas[]` query parameter to this endpoint to receive them.

```
GET /v1/sessions/{session_id}/events/stream
```